**Q: Fixing a bug in anthropic-sdk-python. What does my test need to cover?**

CLAUDE.md, the repository's contributor guide, sets the bar as "Fail before, pass after." A behaviour change comes with a test that fails before the change and passes after it. Cover the negative branch too, so that a wrong implementation fails.

The guide also says to cover every twin. Twins here are the parallel versions of the same code: the sync and async clients, and the beta and stable modules. Testing only the sync client, or only the stable module, leaves a twin uncovered.